A freelance web developer has relaunched Claude Code with her browser test chat enabled and has two questions: which address does she open, and what can she do when another project of hers already occupies that port?

The fakechat server answers the first question itself. On startup it prints its URL to stderr, the standard error stream, in this form:

```
fakechat: http://localhost:8787
```

She opens that address in a browser and types, and the assistant replies in-thread. For the second question, the fakechat plugin offers one setting: `FAKECHAT_PORT` changes the port, so she can move the server off 8787 and leave her other project where it is. All of this assumes the session was started with `claude --channels plugin:fakechat@claude-plugins-official`, since the server won't connect without the channel flag.